Hannah, a category manager with no technical background, has been asked to hook her company's product catalog up to Claude. She expects to hunt for a secret key to copy somewhere, and she wants to know how to undo the link later.

For the Merchkit plugin for Claude, the one requirement is a Merchkit account. The connection happens in one click through OAuth, so there is no API key for Hannah to create or paste. If she or her team later wants to cut the connection, access can be revoked at any time from Settings → API keys → Connected apps. Her steps are short: make sure the company has a Merchkit account, connect with OAuth, and remember that Connected apps page for removing access.